The spending dashboard at a large retailer keeps losing its smaller line items. Each day shows at most 100 groups, and the developer suspects the long tail is being cut off.

That cap belongs to the legacy Claude Enterprise Analytics API reports, `usage_report` and `cost_report`, which hold only the top 100 groups per time bucket. The Usage and Cost Analytics API (beta), at `/v1/organizations/analytics/usage` and `/v1/organizations/analytics/cost`, returns every group in every bucket.

Four other needs also justify the move:

- Grouping by `actor` (the identity behind a request) or `actor_type` together with other dimensions, on both usage and cost.
- Rows ranked by a chosen metric across the whole range, or ordered by time bucket.
- A single integration that serves Claude Console organizations as well.
- Usage and cost by claude.ai project and project tag, if the organization has access to project tags.